# The servers-only stage of a database restore

Restoring a self-hosted Claude Managed Agents database without losing pauses depends on one intermediate state: servers running, sandboxes stopped. The administrator uses it to pause agents again.

Preparation comes before the restore. On Docker Compose, the `sandbox` service is stopped. On Kubernetes, every `cma-dispatcher` Deployment is scaled to 0; existing pods continue to run, so each suspect sandbox is stopped separately. The operator then follows the "Restore a database backup" procedure and halts ahead of its "Start the old server" step. If the encryption key has been rotated since the backup, the server receives both keys before it starts.

On Docker Compose, only `cma-server` starts, joined by the load balancer `lb` where `docker-compose.scale.yml` is in use. Three conditions apply:

- If the server API key was replaced, `CMA_SERVER__API_KEY` in the starting release's `.env` holds the new key. Without that, the old key is accepted again.
- The terminal has no `ANTHROPIC_API_KEY`, `ANTHROPIC_AUTH_TOKEN` or `ANTHROPIC_BASE_URL`, because Compose forwards them to the service.
- `COMPOSE_FILE` is exported there if the stack relies on it. Sandboxes are later started from this same terminal.

On Kubernetes, `helm upgrade` runs on the server chart, while the sandbox chart waits because upgrading it starts sandboxes. With autoscaling, the usual upgrade leaves stopped servers stopped, and the two steps under "Autoscaled servers" apply. An upgrade that fails although the servers are ready is fixed before going on.

Agents are not fully idle in this state. Turns left unfinished can restart with the servers, including their model and MCP calls. For that reason, a vault credential that an agent must not use even briefly is revoked at its issuer before the backup is restored.